A cap on calls per task and a last-call message are the paired limits on the number of calls in a Claude agent loop. The cap is the stop, meaning a limit enforced from outside the model; here the application code enforces it and the model never sees it. The last-call message is the signal, which the model does see: it says that the next call is the final one, so the model can answer before being cut off.